**How often Claude Code runs a policy helper**

Unless told otherwise, Claude Code runs the policy helper, the executable that computes managed settings, a single time at startup. Repeated background runs are opt-in, and they cannot be scheduled more often than once a minute, since the smallest nonzero interval is `60000` milliseconds. Writing `0` switches refreshing off explicitly. Both the interval and the off value go in the integer managed setting `policyHelper.refreshIntervalMs`, shown here with refresh disabled:

```json
{"policyHelper": {"path": "/usr/local/bin/claude-policy", "refreshIntervalMs": 0}}
```